An IT team looking for a fresh installer to distribute through its MDM (mobile device management) or endpoint tool won't find one for the standalone Claude Science desktop app. Downloads have been withdrawn, so the only copies such a tool can deploy are ones the organization obtained earlier. Enterprise organizations had access until January 8, 2027, and for everyone else the cutoff was December 16, 2026. The app is closed, and the place to use Claude Science now is Claude itself.